**Forum thread: "Will server-side fallbacks force me to rewrite my wait loop?"**

*Question.* My Python data agent on the Claude Messages API uses async tools: slow jobs get a `tool_result` with `status: "running"`, the wait tool is declared, and final results go out later. It calls `client.messages.create` today. I want server-side `fallbacks`, which is in beta. How much of my loop survives?

*Answer.* All of its logic. The beta types in the Python SDK include `status` and the wait tool, so your edits are limited to the `create` call and the type names.

First, call `client.beta.messages.create` and send the beta header that belongs to `fallbacks`. That header is for the beta feature alone. Async tools need no header and no beta call, which is why your program already works without them.

Second, rename the types:

```python
from anthropic.types.beta import (
    BetaContentBlock,
    BetaMessageParam,
    BetaToolResultBlockParam,
    BetaToolUnionParam,
)

tools: list[BetaToolUnionParam] = [
    {"type": "wait_20261101", "name": "wait", "max_wait_seconds": 600},
]
messages: list[BetaMessageParam] = []
```

These four replace `ContentBlock`, `MessageParam`, `ToolResultBlockParam` and `ToolUnionParam` from `anthropic.types`. Your own tools go in `tools` as before. Fallback models have a rule of their own when used with async tools, so look that up before you pick one.

*Follow-up.* We have a TypeScript twin of this agent. Same story?

*Answer.* Yes, its beta types also have `status` and the wait tool. Switch the `create` call, send the header, and use `Anthropic.Beta.BetaToolUnion`, `Anthropic.Beta.BetaMessageParam`, `Anthropic.Beta.BetaToolResultBlockParam` and `Anthropic.Beta.BetaContentBlock`. The TypeScript tool type has no `Param` suffix, unlike Python's `BetaToolUnionParam`.